**The result event of a call under async tools**

A call's result event appears at most once on the stream of the thread that made the call. This holds for Claude Managed Agents (beta) sessions with async tools, in which the agent keeps working while tools run. For a custom tool call, timing gives partial evidence of authorship. A `user.custom_tool_result` that shows up before you send yours came from elsewhere. One that shows up after you send is ambiguous, because the call ID doesn't reveal its writer.